**Where to find a worked example of closing the API route**

Developers who need to stop a self-hosted Claude Managed Agents (beta) sandbox from leaking data via `api.anthropic.com` have an example to study. The prevention itself is a proxy outside each sandbox that forwards only that session's calls, with every other route to the API blocked. Anthropic's example uses a spawn script to launch sandboxes. Look in the `anthropics/claude-quickstarts` repository under `managed-agents/self-hosted-sandboxes/openshell` for the NVIDIA OpenShell sandbox example.